**Thirty minutes of patience for a background tool**

Thirty minutes is how long Anthropic's Python example loop for async tools waits when Claude ends its turn with a call still in progress. A call that finishes inside that window has its late result, the final outcome, sent to the Claude Messages API, and the loop goes on. If the window closes with nothing finished, the loop ends. No waiting applies when nothing is running at the end of the turn, because the loop simply ends. The program sets the window with one constant:

```python
MAX_IDLE_SECONDS = 1800
```